The chat service of a public library, built on Claude Sonnet 5.6, passes each response through a cleanup function that discards anything blank before storing it. Follow-up questions about holds and renewals then go out with pieces of Claude's earlier turns missing.

The function is dropping thinking blocks whose text is empty. On models with preserved thinking, such as Claude Sonnet 5.6, those blocks are complete: the `signature` field holds the reasoning in encrypted form. The Claude API needs the whole `content` array of each response sent back, in its original order, with the empty-text thinking blocks included.

The developer stores `content` as received and resends exactly that. Filters like this one are a known cause of breakage, as are serializers and stream parsers. One exception applies: a turn that holds a `fallback` block has its own rule.